**Q: After a turn-scoped system message expires, should I strip it out of the Claude conversation history to save tokens?**

There are no tokens to save. A turn-scoped system message is a kind of mid-conversation system message (a system instruction added partway through a conversation) that applies only until the next user message. From then on it remains in the history, but it renders nothing and costs no input tokens.

Suppose your app adds "answer in one sentence, the user is on a small screen" for a single reply. Once the user writes again, that instruction is no longer in force. You can leave it where it sits in the conversation, and later requests aren't billed input tokens for it.